**Max page size for Compliance API user preferences? And does the page token remember my filters?**

The ceiling for `limit` is 100, and omitting it gives you 20 results per page. Don't rely on the token for your filters. On `GET /v1/compliance/organizations/{org_uuid}/user_preferences` (a beta endpoint for Claude Enterprise organizations that lists members' saved Claude instructions), each follow-up request has to repeat the `include_unset` and `user_ids[]` values you started with. If they differ from page to page, the call fails with 400 Bad Request. Copy the `next_page` value from the previous response, unmodified, into the `page` parameter:

```bash
curl --fail-with-body -sS -G \
  "https://api.anthropic.com/v1/compliance/organizations/91012d09-e48b-438e-a489-1bebfd8fa6f9/user_preferences" \
  -H "x-api-key: $ANTHROPIC_COMPLIANCE_ACCESS_KEY" \
  -H "anthropic-version: 2026-10-21" \
  --data-urlencode "limit=100" \
  --data-urlencode "include_unset=true" \
  --data-urlencode "page=$NEXT_PAGE"
```